**Q: I came across "GraphOS MCP Tools" in the Claude marketplace. What is it actually?**

GraphOS MCP Tools is the marketplace name for Apollo GraphOS Tools, a hosted MCP server built for AI coding agents. Its job is to give an agent direct access to two bodies of material: Apollo's official documentation and the Apollo Connectors specification, which covers REST-to-GraphQL integrations. The marketplace tagline sums it up as "Search Apollo docs, specs, and best practices." The agent reaches that material through three tools, named ApolloDocsSearch, ApolloDocsRead and ApolloConnectorsSpec, and the listing offers an "Add to Claude" option for installing it.